On a fresh sandbox machine with no display, a platform engineer needs a disposable screen for Claude to work on and wants as few moving parts as possible. The Computer Toolset Quickstart in Anthropic's anthropics/claude-quickstarts repository needs a VNC server, a process that serves a desktop remotely, with no password and a screen no larger than 1920×1200.

TigerVNC's `Xvnc` fits because it is one process and needs nothing else. She installs it with `apt install tigervnc-standalone-server`, then starts it and opens a terminal on it:

```bash
Xvnc :1 -geometry 1280x800 -depth 24 -SecurityTypes None -localhost -rfbport 5900 &
DISPLAY=:1 xterm -geometry 160x50 &
```

`Xvnc` asks for a password by default, and `-SecurityTypes None` turns that off. Since the server is then open without a password, `-localhost` keeps it on the local machine.